Training and engaging managers first sped up Claude adoption across departments at one online trading firm. The approach came from a pattern in the firm's adoption analysis: teams whose managers were active Claude users showed significantly higher team-wide uptake than teams depending only on individual champions. That firm is IG Group, and the finding appears in Anthropic's case study on its Claude for Work rollout.